"Chat" and "Chat + Claude Code" are legacy seat types on the Claude Enterprise plan. An organization that was provisioned before the transition to the single Enterprise seat may find them listed in Organization settings > Organization and access. The other legacy plan type is the seat-based plan, which has Standard and Premium seats. Both legacy plan types move to the single Enterprise seat at their next renewal.